**Object Lock default retention and encryption-header policies on an EFS bucket**

An Object Lock default retention is one of two settings that must stay off an S3 bucket used for Enterprise Frontier Safeguards (EFS) on Amazon Bedrock. The other is a bucket policy that denies uploads without an encryption header. Either one makes deliveries to the bucket fail. AWS still accepts a bucket configured this way, so acceptance does not show that it will work. The restriction holds whether the platform serving Claude or its end customer holds the bucket.